# Five mistaken beliefs about Claude Managed Agents safeguards

These corrections apply to Claude Managed Agents, which is in beta under the `managed-agents-2026-04-01` header.

**"Listing a site in `allowed_domains` gives `web_fetch` a URL to open."** It does not. `web_fetch` opens only URLs that have already appeared in the session through an accepted source, and the agent's configuration is not one, even for `allowed_domains` entries. The system prompt and files attached to a user message are excluded too. Send the URL in a user message.

**"Because URLs must appear first, I can drop the allowlist."** The rule makes it less likely that injected text assembles a URL carrying private data. End-user text, search results, fetched pages and custom tool results can all still introduce URLs, so `allowed_domains` stays set.

**"Restricting `web_fetch` restricts the agent's web access."** A domain list on `web_fetch` has no effect on the `bash` tool. The environment's network needs its own limit.

**"`auto` means someone reviews the risky calls."** A permission policy determines how the server treats a tool call. Under `auto`, the server checks each call and allows it, denies it or pauses it for approval, which suits long runs where a person cannot approve every call. It is not a human checkpoint. When a person must see a tool's calls before they run, that tool needs `always_ask`.

**"`always_ask` is safe once my client handles the pauses."** That depends on how the client handles them. A client that allows every paused call without showing it to a person produces the same result as `always_allow`, the policy that skips approval. A client that never responds leaves the session paused indefinitely, so an unattended session needs a client that answers paused calls or interrupts the session.